**Marketplaces from claude.ai in Claude Code**

A claude.ai marketplace is a plugin catalog that claude.ai lists for you, such as your organization's plugin library or your own claude.ai uploads. These listings are available in Claude Code terminal sessions where plugins sync from your claude.ai account. You add such a marketplace by its name, not by a source like a repository address or path. Adding one requires Claude Code v2.1.273 or later.